**Where things are stored: four locations compared in Claude for Manufacturing**

The Claude for Manufacturing plugin keeps an Operations dashboard and a Quality dashboard for each site. Skills update both in place on each later run, which replaces the practice of handing over a page for the user to save over the last one. The plugin's `live-dashboard.md` treats four locations differently.

| Location | What the dashboards do with it |
|---|---|
| Claude artifact store | Holds the two published dashboards and their records |
| `## Dashboards` block on the Open work page | Holds each dashboard's URL, one line per dashboard, written with no approval gate |
| `## Plant context` block | Not used for the URLs |
| M365 and systems of record | No write path |

**Artifact store.** It belongs to the user's Claude account. Records go in through `ArtifactData` action `set` (an overwrite by key) or `batch` for several at once, against the dashboard URL, and trend history comes out through `query` or `list` on the collection. A dashboard there is private until the user shares it in claude.ai. Skills neither share it nor describe it as "shared with the team," "posted," "published to the plant" or "scheduled."

**The two blocks.** A change to `## Plant context` needs two turns and an approval, which an unattended run cannot complete. A dashboard URL is only a pointer to the user's own page and not plant configuration, which is why the skill can write it to `## Dashboards` without asking.

**Plant systems.** Publishing a dashboard is not a write to M365 or to any system of record. The M365 read-only rule in `artifact-style.md` is unchanged, and no skill gains write access to SharePoint, Teams, the ERP, the CMMS or the quality system through the dashboards.